Where should tool calls execute when a self-hosted worker for the Claude Managed Agents beta runs through a cloud platform? Choose a place cut off from what the worker uses to authenticate, bearing in mind that tools run with whatever permissions your process has. Whichever cloud platform you use, two targets should stay out of the tool calls' reach: the worker's cloud credentials and the cloud metadata server.